Before launching customer-paid Claude usage, the founder of a yacht-charter itinerary builder lists two open questions. How does Anthropic learn which product is asking, and under whose account do the servers act when charging a charter company?

Claude Platform OAuth answers with two objects, both in the builder's own Claude organization. The first is the OAuth app, a registration that identifies the product to `auth.claude.com`. It has a client ID, name, logo, homepage, and redirect URIs, so the founder should have the branding and callback addresses ready. The second is the app's operator service account. A service account is a non-human account in a Claude organization, and the operator service account is the one the back end authenticates as to bill a customer.

Claude Platform OAuth is in beta. Endpoints, parameters, and behavior can change, and it might not be suitable for production use.